**Q: I heard the Claude Academy course on Amazon Bedrock only tests you once, at the very end. True?**

No, the testing is spread through the course. "Claude with Amazon Bedrock" on Claude Academy contains 8 quizzes. Seven of them close out a module, one each for working with the API, prompt evaluations, prompt engineering, tool use, Retrieval Augmented Generation, features of Claude and Model Context Protocol. The eighth is the final assessment quiz. The tool use quiz, for example, is labeled Quiz 4 of 8 and is listed at 3 minutes. The Agents module has no quiz of its own in the outline and leads straight to the final assessment. The last item in the outline is a completion badge.